Filling in a rollout spreadsheet for a home-renovation quoting bot on Claude Platform, an engineer has a column headed "goes in our bucket?" She typed "yes, mandatory" in every row to be safe and now wonders whether that overstates things.

It does. Under Enterprise Frontier Safeguards (EFS, in beta) on Claude Platform, customer-owned storage, a bucket in the customer's own cloud account, is required for one row only:

- **Sealed Safety Data** (prompts, responses, and model reasoning, encrypted in Anthropic's format): required.
- **Transcripts** (readable copies of a prompt and response): optional.
- **Safety Cases** (part of Safety Correspondence, reviewed by her team): optional.

She can change two cells to "our choice". That choice is specific to Claude Platform. On Claude Models on Google Cloud (Anthropic managed) and on Claude Platform on AWS, EFS requires the bucket for Transcripts and Safety Cases too.